An independent pharmacists' trade association publishes a member newsletter with Claude's summaries of court rulings. An editor flags two faults in a draft: it cites the wrong section of a statute, and it gives the pharmacy's argument five sentences while dismissing the insurer's in half of one.

These map to two separate success criteria, the standards set in advance for judging legal summarization with Claude. Legal precision requires that terminology and references to statutes, case law or regulations be correct and aligned with legal standards; the wrong section number fails it. Bias and fairness requires an unbiased, fair depiction of the legal arguments and positions; the lopsided treatment fails that one.

The developer adds two distinct checks to the editorial review screen, one for terms and references and one for even-handed treatment of each side.